The parties question of the demand-intake skill, in Anthropic's claude-for-legal litigation-legal plugin, captures four things. The sender is the user's company, plus the specific entity if it is multi-entity. The recipient is the counterparty, with name, entity and address. The recipient audience is whoever actually reads the letter: GC (general counsel), CEO, an individual or in-house legal. The relationship is one of:

```
customer | vendor | ex-employee | competitor | third-party | other
```